**We're comparing Amazon Bedrock, Google Cloud and Microsoft Foundry for model calls from self-hosted Claude Managed Agents. I assume the cloud vendor's terms are the only ones that matter in all three cases?**

That assumption fails for Foundry. With Amazon Bedrock or Claude Models on Google Cloud (Google managed), your organization's agreement with that cloud provider applies to the model calls, data retention terms included.

On Microsoft Foundry, Anthropic's [data use terms](https://www.anthropic.com/legal) apply to the calls under both hosting options, and Microsoft's terms additionally apply to your use of Foundry. Whichever provider you choose, some models have a data retention requirement of their own that applies wherever they're offered.